Troubleshooting a 404 from Anthropic's Compliance API whose message is nothing more than `Not found` starts with the credential. A missing or wrong key is fixed by sending one prefixed `sk-ant-admin01-` or `sk-ant-api01-` in the request header named `x-api-key`. The pattern of failures helps after that. When other calls work with the same correct key and header, and a single URL keeps failing, the path is the suspect; look it up in the Compliance API reference.